n8n is a medium-sized software company in the EMEA region that uses the Claude Platform. According to a Claude customer case study, its product lets technical teams build, orchestrate and deploy reliable AI workflows and agents, pairing the speed of a visual builder with the flexibility of custom code. The case study reported that n8n had earned more than 170,000 GitHub stars, which put it in the top 50 projects of all time, and that its customers ranged from solo founders to Fortune 100 companies.